After a spending limit changes unexpectedly, an organization administrator wants to see the record of what was done. Her security colleague adds a second question: what checks apply when the vendor's own staff carry out something sensitive?

Claude for Government addresses both, as Anthropic described on July 7, 2026. Every administrative action is recorded in a hash-chained audit log, and Anthropic describes the audit logs as tamper-evident, meaning that alterations can be detected. Organization administrators can review the log directly in the product, so she can look for the change there. For her colleague's question, sensitive operations on Anthropic's side require two-person approval. Anthropic grouped these controls under "Oversight by design" when it launched Claude Code and Claude Cowork in public beta in Claude for Government Desktop.